**Q: A colleague told me the RingCentral Phone plugin for Claude is still in beta. Is that accurate?**

Your colleague is right. The Claude marketplace listing for RingCentral Phone refers to it as a beta and calls it "an early step toward bringing RingCentral communications into the AI tools people use every day." The listing also states that the experience will continue to improve with feedback. In its beta form, RingCentral Phone is described as helping individual users manage personal RingCentral communications from Claude, which includes catching up on missed calls, searching SMS conversations, reviewing voicemail, and getting help sending SMS messages.